A team lead, Adaeze, committed four interface preferences to her repository's `.claude/settings.json` so that every teammate would share them. Nothing changed: the left arrow still switches views, the pull request badge still shows, and the editor still opens without Claude's reply.

All four keys are Claude Code global config settings, which belong in `~/.claude.json`. Claude Code ignores them in any `settings.json` file, so each person sets them in their own `~/.claude.json`:

```json
{
  "externalEditorContext": true,
  "leftArrowOpensAgents": false,
  "prStatusFooterEnabled": false,
  "showNotificationPreviews": false
}
```

`externalEditorContext` shows Claude's previous response in the `Ctrl+G` editor buffer. `leftArrowOpensAgents` controls whether `←` on an empty prompt backgrounds the session and opens agent view. `prStatusFooterEnabled` controls the footer's pull request or merge request badge. `showNotificationPreviews`, which requires v2.1.348 or later and is rolling out gradually, controls conversation previews in terminal desktop notifications.